**Once the corporate-legal plugin's setup interview is done, is my practice profile basically finished?**

It works at that point, but it is meant to keep changing. The cold-start-interview skill in the corporate-legal plugin, part of Anthropic's claude-for-legal GitHub repository, tells Claude to close setup with a note headed "Your practice profile learns." The practice profile is the config file holding your house positions. According to the note, when a skill's output feels off, that is usually a position to tune, and the output will tell you which one. The note ends with this claim: "Ten minutes of setup gets you a working profile. A month of use gets you one that reads like you wrote it yourself."